**Can someone show a successful response from the enrollment link call? I need a fixture for my tests.**

A 200 response from the Create Enrollment URL endpoint, `POST /v1/user_profiles/{user_profile_id}/enrollment_url` in the beta User Profiles API, looks like this:

```json
{
  "expires_at": "2026-03-15T10:15:00Z",
  "type": "enrollment_url",
  "url": "https://platform.claude.com/user-profiles/enrollment/M3J0bGJxZ2ppMnptbnB1"
}
```

This is a `BetaUserProfileEnrollmentURL` object. Your tests can assert that `type` equals `enrollment_url`, since it always does, and that `expires_at` parses as an RFC 3339 date-time. The `url` is what you send to the end user, and it is valid until `expires_at`.

The endpoint serves Claude Platform on AWS, where it links a profile's end customer to the Verification Portal; the Claude API uses an action URL instead.